**Q: I planned to keep all of my agent's long-term notes in one big document inside a Managed Agents memory store. Is there a size cap?**

Yes, each memory is limited to 100KB. In Claude Managed Agents memory stores (public beta), a memory is a single text file with a `mem_...` ID, addressed by its `path` within the store. One growing document would eventually run into that cap, and the recommended layout is many small files.

Split the notes by topic and give each topic its own path. In Python, with an existing `store`, one such file is created like this:

```python
client.beta.memory_stores.memories.create(
    store.id,
    path="/formatting_standards.md",
    content="All reports use GAAP formatting. Dates are ISO-8601...",
)
```